**Indexing job runs nightly, search runs per request, and different people wrote them. Do both sides of our Voyage AI RAG pipeline need the same `embed()` arguments?**

They should differ in one argument, `input_type`. The job that embeds your corpus passes `"document"`, and the search handler passes `"query"`. Both must set it: for any retrieval task, RAG included, don't leave `input_type` out and don't set it to `None`. Voyage AI uses the value to prepend a special prompt to the text before embedding, which can yield better dense vector representations and, in turn, better retrieval quality.

With the `voyageai` Python package:

```python
import voyageai

vo = voyageai.Client()

documents = ["Refunds are issued within ten days.", "Orders ship on weekdays."]
query = "How long does a refund take?"

doc_embds = vo.embed(documents, model="voyage-4", input_type="document").embeddings
query_embd = vo.embed([query], model="voyage-4", input_type="query").embeddings[0]
```